**Same request, different channel, different result**

Two people who ask Claude Tag for the same thing in one Slack channel get the same capability, while one person may find that Claude does more in `#platform-eng` than in a general channel. The reason is that a channel session's reach is tied to scope and not to the requester. An admin applies connectors, repositories, and plugins, directly or in a bundle, to a channel, a workspace, or all of Slack, and that single setup serves everyone inside the scope. This admin-applied reach is called agent access.